The tres-onboarding skill is one of the skills in the TRES Finance plugin for Claude Code, the official TRES Finance plugin for blockchain accounting workflows, ledger management and transaction analysis. Its files are in the anthropics/claude-plugins-community GitHub repository, under `tres-finance-plugin/skills/tres-onboarding/SKILL.md`. The skill's job is to orchestrate the end-to-end onboarding of a new entity, customer or account into TRES Finance.